# Five mistakes that undo a Managed Agents model migration

Each entry describes an error made while changing models in Claude Managed Agents (beta), followed by what the platform does about it. Parts differ on Amazon Bedrock.

**1. Sending a partial `coordinator` block.** An advisor is a second model the agent consults, and it is configured in the agent's `multiagent` block. When the retrieved block has the `coordinator` type, every setting omitted from the update takes its default. Send the whole block as retrieved, with the advisor's new model. The short form, `type` and `advisor` only, is for the `multiagent_20261001` type, where the agent keeps the block's other settings.

**2. Updating an `ant apply` agent through the API.** The next `ant apply` refuses to run. The new `model` object belongs in the agent's file.

**3. Updating a Terraform-managed agent outside Terraform.** The next `terraform apply` puts the old model back. With the Terraform provider, the object goes in the agent's resource.

**4. Forgetting the override in session-creation code.** If code overrides the model when it creates a session, the new model and its settings must be set there too. An override that names a retired model returns a 400 error, whereas one that names a supported model replaces the agent's retired model for that session.

**5. Checking only the agent's own model.** After a retirement, creating a session returns a 400 error when the agent version's model is retired, when its advisor model is retired, or when the agent lists another agent that uses the retired model. A request that sets a retired model on an agent gets a 400 as well.